**Setting "Assignment required?" for the Claude for M365 Bedrock role**

"Assignment required?" limits who gets a token for the role. In the Microsoft Entra admin center:

1. Under Enterprise applications, search for the application ID in the role's trust policy. Anthropic's is `c2995f31-11e7-4882-b7a7-ef9def0a0266`, listed only after consent.
2. Under Permissions, confirm admin consent, including Microsoft Graph consent for Outlook. Users cannot consent for themselves once assignment is required.
3. Under Users and groups, add everyone who uses the add-in. Assigning a group requires Microsoft Entra ID P1 or P2, and nested group members are not included.
4. Under Properties, set "Assignment required?" to Yes and save.